Marisol manages IT for a state transportation department that is rolling out Claude for Government. On Monday, staff in two different divisions report that they can't use Claude, and she has started a spreadsheet of guesses about the cause, with a column for who might fix each one.

As a tenant administrator, she already has a page built for this. The **Readiness** page in the Claude for Government tenant admin portal shows what is blocking the tenant's organizations from using Claude and where each item is resolved. It serves tenant administrators in two situations: setting up a deployment, and finding out why users in any organization are unable to use Claude. Marisol is in the second one. She opens **Settings > Readiness**, reads the checks on domains, routing rules, sign-in failures and billing, and sees for each unfinished one who clears it.